A retired teacher who edits his neighborhood association's newsletter hears that getting good results from an AI model is a technical specialty, and he doubts that he can learn it. Anthropic's article "Best practices for prompt engineering for 2026" describes something simpler. At its most basic level, it says, prompt engineering is just modifying the query passed to a large language model (LLM), and often that means adding information to the query before making the actual request.

The harder part is selection. According to the article, knowing which information is the right information to share is the secret to engineering an effective prompt. So before typing his request for a notice about the park cleanup, the editor decides what bears on it, such as who reads the newsletter and what the notice should achieve. He writes those details first and then asks for the notice.